The Google Docs listing in the Claude marketplace names four situations in which it describes the connection as useful. The first is revising reports, and the second is turning rough notes into a polished draft. The third is reviewing a document that someone else shared with the user. The fourth is applying feedback across a long document.